**I did a Save As on my workbook, opened Claude in the copy, and it offered my chat from the original. How did it know?**

When the task pane opens in Excel, PowerPoint, or Word, Claude for M365 writes a random identifier into the document as an add-in setting named `claude.fileId`. The identifier lets the add-in recognize the file after a rename or a Save As, and reopen your most recent conversation in that file the next time the pane opens there. A Save As copy carries the same identifier. In a copy, or in the same file under another name or folder, the pane offers the earlier conversation and does not reopen it.